Connections to a Model Context Protocol (MCP) server must be properly cleaned up when a Python application finishes using them. One way to make that happen automatically is to write a wrapper class of one's own that handles the cleanup. This is the pattern taught in the Claude Academy course "Introduction to Model Context Protocol", where the wrapper is a custom MCP client class and the resource inside it is the MCP Python SDK's Client Session.